**We're on Claude Enterprise. Can I pilot our own Azure encryption key with one team, and maybe give each department its own key later?**

Neither is possible within one organization. On Claude Enterprise, customer-managed encryption keys (CMEK) apply to the whole organization, and you can add only one key. Attaching a key to an individual workspace is how Claude Platform works, not Claude Enterprise.

Adding the Azure Key Vault key turns off or changes some features for every user, and it can't be undone, since the key can be neither removed nor replaced. For a pilot, use a separate organization to try CMEK first, and learn which features are affected before you add a key to your main one.